**Worked Example: Returning to a Project with Cowork Memory**

Consider a developer who opens a new Cowork session on a project after some time away, with the Cowork Memory plugin from the Claude marketplace installed. The steps below match each moment to the skill that the plugin's listing describes for it.

1. **The session begins.** The cowork-mem skill, which provides persistent memory across Cowork sessions, is meant to be used at the start of every session. Its job at this point is to recall what happened before.

2. **The developer gets oriented.** She types "catch me up on this project". That request belongs to smart-explore, the skill that explores a project or codebase using memory as a guide. "Give me an overview" would point to the same skill.

3. **She asks about priorities.** Her next message is "what should we do next". This fits make-plan, which creates a work plan using memory context from past sessions. "Help me prioritize" is another request of the same kind.

4. **Work resumes.** She says "pick up where we left off". The matching skill is do, the memory-aware task runner, which executes a task using memory for context. A narrower request in the form "fix Z" or "implement Y" is also meant for do.

5. **Context is saved along the way.** During the work she makes a decision and changes several files. The cowork-mem skill applies again here, because it is also meant to be used throughout any session to save important context such as decisions and file changes.